**`deployment/cma-dispatcher` logs and the `session_id` they reveal**

`deployment/cma-dispatcher` in self-hosted Claude Managed Agents logs, every 5 minutes, the sessions that look deleted yet still have a volume. This filter can print those lines, each with the ID after `session_id`:

```bash
kubectl -n cma logs deployment/cma-dispatcher --since=6m \
  | grep "could not check the claim's session" | grep "403 Forbidden"
```

If your session is absent, retry after 5 minutes. If it's absent again, query by label, replacing `sandboxes` with `sandboxclaims` outside GKE:

```bash
kubectl -n cma get sandboxes -l anthropic.com/session-id=<session-id>
```

An empty result means that the volume is gone. A listed sandbox means that cleanup continues.